A two-person startup offers a lunch-poll bot to other companies on Zoom. The founders want to prepare default settings whenever a company adds the bot, and tidy up those records once a company takes it away again. They need to know how their server learns of either moment.

The Team Chat skill in the partner-built Zoom plugin, found in Anthropic's knowledge-work-plugins repository, identifies two Zoom Chatbot API webhook events for this. `bot_installed` is sent when the bot is added to an account, and its listed use is to initialize bot state. `app_deauthorized` is sent when the bot is removed, and its listed use is cleanup.

In practice, their webhook handler gets one branch for `bot_installed`, which creates the starting settings, and another for `app_deauthorized`, which clears them. The two names do not share a prefix: arrival starts with `bot_`, removal with `app_`.